`enabledPlugins` is what turns on plugins from a Claude Code seed (a plugins directory populated at build time), since being in the seed doesn't enable a plugin. Add an entry for each wanted plugin in managed settings or in the repository's `.claude/settings.json`. To verify, run this inside the image:

```bash
claude -p "hello" --output-format stream-json --verbose
```

In the `init` event's `plugins` list, every loaded plugin's `path` should fall under the seed, for example `/opt/claude-seed/cache/your-marketplace/code-formatter/1.0.0`.